**Why would a restore procedure care which terminal window I type `docker compose` in? I'm fixing records on self-hosted Claude Managed Agents after loading a backup.**

The concern is your client's variables. To correct the restored records, you point your client at the server in a second terminal. Running `docker compose` from that terminal would pass the client's variables to the server.

Split the work between two windows. The first one is for Compose commands, including the later `docker compose up --build -d` that starts the rest of the stack. The second one is for the client work: repeating changes made after the backup and managing environment keys with `cma-server-admin`. When you need Compose again, switch back to the first window.